Messages that worked and an ideal customer profile are two things a team can hand to Claude for outbound sales work. They serve as examples of how that team operates, which matters because Claude's drafts are written against whatever context has been supplied. The advice to provide such examples comes from Anthropic business development rep John Albert, who included it among his getting-started tips for business development teams in August 2026.